**Identifying patient subgroups from H&E slides**

Suppose a researcher wants TCGA Lung Adenocarcinoma cases with low immune infiltration, because those patients might be resistant to immunotherapy. Subgroups that generalist models miss can be identified through granular profiling of 6 cell types, neutrophils and eosinophils among them, together with spatial analysis of tumor micro-environment structures. Claude does this kind of stratification, for Research Use Only, through the Owkin connector and its Pathology Explorer agent.